**`block_not_removed` (HTTP 503)**

`block_not_removed` is the error code that the Admin API's Approve Connector Request endpoint sends with HTTP status 503 when most of the work succeeded. The connector was enabled and the Connector Request was approved, but the Connector Request Block, which keeps members from asking for the connector, could not be removed. Repeating the request finishes the operation, and so does deleting the block. The endpoint is part of the Connectors API, in beta for Claude Enterprise organizations only. Claude Console organizations and organizations with HIPAA readiness enabled cannot call it.